### Setting thresholds once the data is in

*My habit is to run the final eval of our cheaper Claude setup, see how the numbers land, then pick sensible thresholds. More realistic that way, no?*

Reverse the order. In a cost-reduction search, the three adoption gates go on paper before the joint confirm fires, that being the last run, which tests model, prompt and effort as one configuration. All three gates must pass:

1. **Quality band:** the held-out score falls within a named band of the incumbent, your current configuration.
2. **Cost margin:** the candidate is strictly cheaper beyond a registered margin, at the stated pricing basis.
3. **Mechanism:** the predicted cause shows in the measurements, such as fewer tool calls.

Register them before the first round of the search, and report the confirm against those same gates.